A builder who sorts out which parts of a build AI should take on, and which parts it shouldn't, is drawing a line between the AI's work and their own. Claude Academy's AI Fluency for Builders course treats this choice of what goes to AI and what the person keeps as a distinct competency. Within the 4D Framework for AI Fluency, its name is Delegation.